On Monday morning, nobody on Adaeze's team can start Claude Code. She had deployed a provider restriction on Friday and typed the only entry as `"bedrok"`.

The managed setting `allowedProviders` (Claude Code v2.1.285 or later) handles unknown names this way: an entry that Claude Code doesn't recognize as a provider name is dropped and reported, and the rest of the list stays enforced. When every entry is unrecognized, or the list is empty, Claude Code refuses every provider and doesn't start on the machine. Her single typo left nothing valid.

Had she written `["anthropic", "bedrok"]`, the Anthropic API would have stayed available and Amazon Bedrock sessions would have been refused. The correction is the exact name:

```json
{
  "allowedProviders": ["bedrock"]
}
```

An empty array is not a way to lift the restriction. Leaving the key unset is what lets any provider be used.